Noor, a technical writer, wants the complete list of options for scripting checks against a Model Context Protocol (MCP) server. She added `--help` to the end of her usual command and got help text that was not the flag reference she was after.

In the MCP Inspector, `--help` depends on whether a mode flag (`--web`, `--cli` or `--tui`) is present. Without one, `-h` or `--help` anywhere on the command line, even after a server command, prints the help of the `mcp-inspector` launcher and exits. With a mode flag, it is forwarded to the chosen client.

```bash
mcp-inspector node server.js --help   # launcher's help, then exit
mcp-inspector --cli --help            # the CLI's full flag reference
```

Noor needs the second form, because scripting is done with the CLI client. The name `mcp-inspector` refers to the binary that `npx @modelcontextprotocol/inspector` runs.